**What counts as an "optional parameter" when Claude totals up my schemas?**

*First project with structured outputs, on Claude Sonnet 5.5. I have a JSON output schema plus a few strict tools, and I don't know what gets added up.*

Any parameter that you leave out of a schema's `required` array is optional. Claude Sonnet 5.5, like Claude Mythos Preview and all other models versioned 5.5 or lower, permits 24 of them per request. The count is one shared total: the JSON output schema and every tool marked `strict: true` contribute to it together. It fills quickly. Four strict tools with six optional parameters apiece come to 24, which is the limit, even though each tool looks modest. If you reach it, move parameters into `required` where you can.